**Q: I renamed a managed MCP server yesterday, and our tool approval rules seem to have stopped working. What happened?**

Two things can break when you rename an entry in `managedMcpServers`, the key for organization-pushed MCP servers in Claude Desktop on 3P (third-party). First, if a plugin's server matched the entry by name, the entry's `toolPolicy` (its per-tool approval settings) may no longer apply to that plugin server. Second, a permission policy's rules for the server do not carry over in the Admin Console, so you have to enter them again. Check both places. The rename also resets users' own on/off choices and tool permissions, so tools that individual users had blocked are unblocked as well.